**`state.json` for a Claude Code background session**

`~/.claude/jobs/<id>/state.json` holds the per-session state that Claude Code displays in agent view, the research-preview screen for background sessions. The file isn't meant to be parsed, since files under `~/.claude/jobs/<id>/` are not a stable interface. Read the state through this command instead, which prints sessions as a JSON array and exits:

```bash
claude agents --json
```

The path starts at `~/.claude` unless `CLAUDE_CONFIG_DIR` sets another config directory.